"What do I actually say to it?" asks a developer of a recipe assistant whose answer broke off halfway through the baking steps. She has saved the text that arrived and needs wording that makes Claude finish the recipe.

With Claude 4.6 and later models, an interrupted Messages API stream is continued by a new request with a user message such as this sample prompt: "Your previous response was interrupted and ended with [previous_response]. Continue from where you left off." The saved text replaces `[previous_response]`. With the Python SDK:

```python
client = anthropic.Anthropic()
saved = "Step 4: Fold in the flour and"

with client.messages.stream(
    model="claude-opus-5-6",
    max_tokens=1024,
    messages=[
        {"role": "user", "content": "Give me a banana bread recipe."},
        {"role": "user", "content": f"Your previous response was interrupted and ended with {saved}. Continue from where you left off."},
    ],
) as stream:
    for text in stream.text_stream:
        print(text, end="", flush=True)
```

The prompt carries both required parts: the partial response and the instruction to continue.